The dd-meeting-prep skill, part of the private-equity plugin in Anthropic's anthropics/financial-services repository, has Claude flag specific areas to dig into during a diligence meeting, based on what is already known. Its Red Flags to Probe step lists five: inconsistencies in the CIM (confidential information memorandum) or financials, customer concentration or churn signals, management team gaps or recent departures, unusual accounting treatments, and missing data room items.